**Decision guide: does grtwo-docs fit the job?**

The Claude marketplace on claude.com lists a plugin called grtwo-docs. These questions compare a user's situation with what that listing states.

**Is the goal to share a document from within Claude?** That is the plugin's stated use. With grtwo-docs, shareable documents are published and managed directly from Claude, with no need to step out of the conversation.

**Will the document need attention after it is published?** Management is included. A user can list their documents, change a title or the body text, and delete whatever is no longer needed. A document's content can also be fetched by its slug, meaning the short text identifier of that document.

**Do the tools cover the operations required?** There are five of them, and the complete set is:

- `publish_document`
- `get_document`
- `list_documents`
- `update_document`
- `delete_document`

One name refers to publishing, and the remaining four line up with retrieving, listing, updating and deleting.

**Is there a grtwo-docs account to connect?** The connection is made with OAuth, a standard way of authorizing an application to work with an account at another service. The account involved is the user's grtwo-docs account.

**Is the right plan in place?** The listing sets a condition here: "Requires a Pro or Pro Plus subscription." A user with neither plan does not meet the requirement.

For someone who answers yes to these questions, the plugin's marketplace page carries an "Add to Claude" link, which opens in a new tab.